**Paused tool calls in a run that nobody watches (Rust)**

A nightly job using Claude Managed Agents (beta) has no person available when a tool call stops for approval. The right answer in that case is to deny, and approving all paused calls automatically is never acceptable. Such calls are `AgentToolUse` or `AgentMcpToolUse` events whose `evaluated_permission` equals `Some(BetaManagedAgentsAgentEvaluatedPermission::Ask)`. The Rust client answers through `user_tool_confirmation`. `Allow` belongs to calls that a person or a rule of yours has accepted.

```rust
use anthropic::types::beta::sessions::events::{
    BetaManagedAgentsEventParams as UserEvent,
    BetaManagedAgentsUserToolConfirmationResult as Decision, EventSendParams,
};

let reply = UserEvent::user_tool_confirmation(&call.id, Decision::Deny);
events.send(EventSendParams::builder().session_id(&session.id).events([reply]).build()).await?;
```